A visual effects shop builds its workstations from a disk image that already holds the team's Claude Code plugin catalogs under `/opt/acme-corp`. Nadia, the systems administrator, wants to permit those on-disk copies by location.

The managed-only allowlist `strictKnownMarketplaces` has two source types for this, and both require a `path`. A `file` entry takes the absolute path to a `marketplace.json` file. A `directory` entry takes the absolute path to a directory that contains `.claude-plugin/marketplace.json`. Nadia picks the type according to whether she is pointing at the marketplace file itself or at the folder above `.claude-plugin`.

```json
{
  "strictKnownMarketplaces": [
    { "source": "file", "path": "/opt/acme-corp/plugins/marketplace.json" },
    { "source": "directory", "path": "/opt/acme-corp/approved-marketplaces" }
  ]
}
```

Both types match exactly, so each entry allows only the path written in it.